**A missing database client**

Aisha leads a data engineering team. Claude, working from their Slack channel, reports that the database client the task needs isn't installed. One analytics project also depends on a specific language runtime that nothing else uses.

Every Claude Tag session runs in an isolated sandbox with a standard set of preinstalled tools. Anything beyond that set can be added in one of two places, and the choice depends on how widely it's needed:

* **Every session in a channel:** an admin adds the install commands to the setup script of the environment that the channel's sessions run on.
* **One repository:** the install commands go in that repository's `CLAUDE.md`.

Aisha asks an admin to put the database client in the environment's setup script, since all of the channel's work uses it. The runtime goes in the analytics repository's `CLAUDE.md`, which Claude follows as guidance when a task needs it.